**Campfire and the Limits of Rule-Based Accounting Automation**

Campfire is a modern accounting software provider whose customers are high-growth tech companies. Anthropic's case study of the company classifies it as a small financial services business in North America that builds on the Claude Platform. Campfire uses Claude to automate complex accounting tasks and to shorten the monthly close, the process by which an accounting team finalizes its books for the month.

The Claude-powered platform covers five areas: invoicing, billing, revenue accounting, financial statements, and AI-powered conversational reporting.

According to the case study, traditional accounting software had gone as far as it could with rule-based automation, and accounting teams remained bogged down by manual tasks. Campfire decided which AI projects came first by looking at two signals: usage data, and the time that customers spent in its software. The goal was a faster monthly close, with the condition that accuracy and auditability be maintained.

The case study reports three results for customers on the platform. Close times fell by three days per month on average. Time spent on bank reconciliation, the work of checking bank statements against a company's own records, dropped by 90%. Time spent on reporting dropped by 50%. The three-day figure is an average across Campfire's customers, while the other two figures are percentage cuts in the time given to a particular kind of task.